Control over what Claude can reach in Roam is set graph by graph. Each Roam graph is connected only when its user chooses to connect it, each one receives its own access level, and any of them can have its access changed or be disconnected whenever the user wants. These controls belong to the Roam Research connector, listed in the Claude marketplace on claude.com.